`permissions.blockReadsOutsideWorkingDirectories` is a Claude Code settings key that narrows what sandboxed shell commands can read. It works with Bash sandboxing, the feature in which the operating system limits the shell commands Claude runs. Set the key to `true` in a settings file, and sandboxed commands are limited in what they can read in your home folder and in common mount points such as `/mnt`. Your working directories stay readable, along with some files that Git and Claude Code need. The key requires Claude Code v2.1.257 or later.